# Troubleshooting `Anthropic::FoundryClient` in the Ruby SDK

`Anthropic::FoundryClient` is the class in the Anthropic Ruby SDK that connects to Claude in Microsoft Foundry. The three situations below follow from how the client is designed to work.

## Memory use rises during a file or skill upload

**Cause.** Foundry insists on a `Content-Length`. The client therefore holds a file or skill upload in memory while sending it, where it might otherwise have streamed the data.

**Response.** Treat this as expected behavior on Foundry, and size the process for the uploads it sends.

## Requests go to a host you did not intend

**Cause.** The client builds its address from the `resource` value, following the pattern `https://{resource}.services.ai.azure.com/anthropic/`.

**Response.** Check the resource name first. If you need an endpoint that does not follow this pattern, stop passing `resource` and pass `base_url`. Setting the `ANTHROPIC_FOUNDRY_BASE_URL` environment variable serves the same purpose.

## The Entra ID token code runs more often than expected

**Cause.** To authenticate with Microsoft Entra ID and not with an API key, the client is given `azure_ad_token_provider`, a callable returning an access token for the scope `Anthropic::FoundryClient::ENTRA_ID_SCOPE`.

```ruby
anthropic = Anthropic::FoundryClient.new(
  resource: "example-resource",
  azure_ad_token_provider: -> { fetch_entra_id_token(scope: Anthropic::FoundryClient::ENTRA_ID_SCOPE) }
)
```

Each attempt at a request calls this provider, and a retry counts as an attempt. One call from your code can therefore run the provider several times.

**Response.** Add caching inside your own token function, named `fetch_entra_id_token` above. It should hand back the stored token and fetch a fresh one only when the stored token is close to expiry.